The head of a university's digital services office wants one line per department showing when anyone there last used Claude. Her assistant currently downloads every person's row and finds each department's latest date by hand.

If the departments are set up as RBAC (role-based access control) groups, the Claude API's List User Activity endpoint (`GET /v1/organizations/analytics/users`) does that aggregation. Adding `group_by[]=rbac_group_id` returns a row per group in place of per-member rows. On these grouped rows, `last_activity_date` is the latest day any member of the group was active, so one active member is enough to set it. In single-day mode it is just the requested `date`, which makes a range with `starting_date` and `ending_date` the better request for her question.

The call needs a Claude Enterprise plan and an API key with the `read:analytics` scope. The field is omitted while last-activity reporting is not enabled for the organization.